**Why does the QuickDesign skill build talking-avatar videos in Seedance instead of chaining text-to-speech and lipsync?**

QuickDesign's UGC video pipeline (`quickdesign/skills/quickdesign/pipelines/ugc-video.md` in the anthropics/claude-plugins-community GitHub repository) argues that its multi-segment Seedance 2.0 reference-to-video (R2V) method beats legacy TTS + lipsync chains on five counts. Audio is native, since Seedance 2.0 generates lip-synced dialogue inside each segment. The voice stays continuous because Segment 1's audio is passed as a reference to later segments. On cost, it estimates about 1450 to 1500 credits for a ~36-second promo. On speed, Segments 2..N render in parallel. Visual coherence is the fifth count, with angle and framing changes treated as intentional cinematography. These are the pipeline document's own claims and estimates.